Listed, marked and approved are three different states for a customer in Enterprise Frontier Safeguards (EFS) onboarding on Claude Platform. Appearing on Anthropic's eligibility list makes a customer eligible, provided they have a direct agreement with the platform, but it doesn't grant EFS approval. For that reason the platform marks the customer's user profile as eligible. Approval is Anthropic's own decision, usually made within seconds, and Anthropic can still decline a customer who was marked.